Elena is assembling a library of her team's best Claude questions from telemetry. A colleague swears he typed a useful one on Tuesday, yet no matching record exists in the collector.

Nothing has to be misconfigured for this to happen. In Claude Desktop on third-party (3P), content capture adds message text to the OpenTelemetry export when `otlpContentCapture` includes `userPrompts`, and the text arrives in `user_prompt` events. The collector doesn't get a `user_prompt` event for some messages that people send.

On Claude Desktop 5.11492.5 and later, the collector gets the event for more of these messages, so updating older devices narrows the gap. Content capture alone still shouldn't be relied on to keep what people type. For her library, Elena should have colleagues save their good prompts some other way as well.